Before Claude classifies a GitHub issue in the Claude Cookbooks repository, it collects the issue's text and discussion. It asks the GitHub CLI for the number, title, body, author, labels, state, comments and creation time, with the issue number substituted for `$ARGUMENTS`:

```bash
gh issue view $ARGUMENTS --repo anthropics/claude-cookbooks --json number,title,body,author,labels,state,comments,createdAt
```

That lookup is the first of eight steps in `.claude/commands/review-issue.md`, the review-issue command of anthropics/claude-cookbooks.